# Four Zoom Events API resources compared

The Events API inventory in the partner-built Zoom plugin for Claude groups its operations under tags. Three tags (Events, Event Access and Exhibitors) follow one pattern: a collection path for listing and creating, and an item path for reading, updating and deleting. The Attendee Actions tag departs from it.

| | Events | Access links | Exhibitors |
|---|---|---|---|
| Collection path | `/zoom_events/events` | `/zoom_events/events/{eventId}/access_links` | `/zoom_events/events/{eventId}/exhibitors` |
| List (GET) | `getEvents` | `getEventAccessLinks` | `getExhibitors` |
| Create (POST) | `createEvent` | `createEventAccessLink` | `createExhibitor` |
| Added for the item path | `/{eventId}` | `/{accessLinkId}` | `/{exhibitorId}` |
| Read one (GET) | `getEventInfo` | `GetEventAccessLink` | `getExhibitorInfo` |
| Update (PATCH) | `updateEvent` | `updateEventAccess` | `updateExhibitor` |
| Delete (DELETE) | `deleteEvent` | `deleteEventAccessLink` | `deleteExhibitor` |

Event Access consists of exactly those five operations. Events and Exhibitors each carry a sixth. For Events it is POST `/zoom_events/events/{eventId}/event_actions` (`EventActions`), and for Exhibitors it is GET `/zoom_events/events/{eventId}/sponsor_tiers` (`ListSponsorTiers`), which lists sponsor tiers.

Attendee actions offer only GET and PATCH, at two levels. For a whole event, `/zoom_events/events/{eventId}/attendee_action` lists them with `ListEventAttendeeActions` and updates them with `UpdateEventAttendeeActions`. For one session, `/zoom_events/events/{eventId}/sessions/{sessionId}/attendee_action` does the same with `ListSessionAttendeeActions` and `UpdateSessionAttendeeActions`.

Capitalization of operation IDs is not uniform: `GetEventAccessLink` starts with an uppercase letter, while `getEventAccessLinks` starts with a lowercase one.